**Kickoff checklist: hill-climbing as part of a Claude model migration**

Use this list when an app is moving to a newer Claude model and its prompts will be tuned for that model through `/claude-api hillclimb`, the flow that repeats eval runs and changes until the score stops moving or the budget runs out.

1. **Confirm the eval script.** The flow cannot begin without one. You need a command-line script that sends a fixed prompt set through the app, prints a score and saves per-case results. Note the command and the output location.

2. **Search before you build.** Look through the codebase for a runner or wrapper for this eval that already stores each case's transcript, `model`, `usage` and grade. Write something new only after that search.

3. **See real output.** Execute the eval once to confirm that it works and to learn the shape of what it writes. A recent results file can serve instead if one is handy.

4. **Check what the score represents.** The eval should measure the outcome that the migration is meant to improve. A behavior that you believe tracks the outcome is a proxy. If you rely on one because the real measurement is too expensive for every round, say so before starting, and plan a single final run of the winning version on the real eval.

5. **Study the target model's differences.** Review the breaking changes and behavioral shifts of the Claude model you are moving to, so that the changes proposed in each round take them into account.